**Archive Service Account**

Archive Service Account is the beta Claude API endpoint for archiving a service account. It is a POST request to the account's own path with `/archive` appended:

```
POST /v1/organizations/service_accounts/{service_account_id}/archive
```

The `{service_account_id}` placeholder identifies the account being archived. The call requires an OAuth access token with the `org:admin` scope, and it does not accept Admin API keys.